A catheter company's patent attorney wants to know which ordinary-sounding part names are likely to be fought over. The `/claim-chart` skill in Anthropic's claude-for-legal repository lists structural-term cognate families, groups of related nouns that Claude flags proactively as `structural-term-cognate`. Her field, fluidics and catheters, has lumen/channel/bore/passage/conduit.

Mechanical fields supply several more: barb/thread/projection/ridge/fin/tooth for fasteners and anchors, hub/boss/flange/collar/shoulder for mechanical housings, and socket/recess/pocket/cavity for fasteners and joints. Electrical and electronic claims have contact/terminal/pad/lead, and optical claims have lens/reflector/window/aperture. The structural family is wall/member/support/strut/rib, and the surfaces family is surface/face/interface.

The list is not exhaustive. Claude is told to flag any structural noun that could reasonably be read narrowly or broadly, such as a pointed barb versus any projection.